**Which credential checks a linked customer's status?**

*My back end needs to ask whether a customer is still linked to our Claude Platform OAuth app. I assumed I'd have to set up a federation rule with some special scope. Which one?*

You most likely need nothing special. In the Claude Platform OAuth beta, checking a customer's status or calling the unlink endpoint is done as your app's operator service account. That account authenticates with an access token obtained from Workload Identity Federation. The token has to come from a federation rule with the `workspace:developer` scope, and `workspace:developer` is the default. A rule left on the default scope therefore already qualifies. If someone gave your rule another scope, get the token from a rule that has `workspace:developer`.